# Troubleshooting: reading the checks on a new self-hosted Agent Proxy

After the `agent-proxy` systemd unit for Claude Code's self-hosted Agent Proxy (public beta) is enabled and started on its Linux VM, these checks show whether it works. Each entry names a failing result and the passing result to compare it with.

**`/readyz` doesn't return 200.** Allow about 30 seconds after the start. Run `curl http://127.0.0.1:8081/readyz` on the VM itself.

**`doctor` doesn't pass.** Confirm how you ran it. `claude self-hosted-agent-proxy doctor --key-file <path>` runs as the proxy's account, through the full path of that account's `claude`.

**The listener certificate doesn't verify.** Test from a machine in the runners' network, trusting only `serving-ca.crt`, the certificate authority (CA) that signed the listener certificate:

```bash
timeout 10 openssl s_client -connect <proxy-host>:8443 -CAfile serving-ca.crt -verify_hostname <proxy-host> -verify_return_error -brief </dev/null
```

Success prints `Verification: OK`. If runners connect by IP address, replace `-verify_hostname` with `-verify_ip`.

**The outside test returns curl error `(60)`.** This test is meant to fail at the connection. From a machine inside the proxy's private network but outside the runners' address range, run:

```bash
curl --noproxy '*' -sS --connect-timeout 5 https://<proxy-ip>:8443
```

Error `(28)` or `(7)` is the passing result. Error `(60)` is a certificate error, which shows that the connection reached the listener. Run the test a second time with the VM's IPv6 address in brackets.

**A host that sessions call gives a TLS error from the VM.** Every such host has to respond with an HTTP status and no TLS error. For one that uses a private CA, add trust for that CA on the VM.

Once everything passes, record when the key and certificates expire, and remove setup-only egress from an outbound allowlist if you have one.